**Is the version header mandatory when I disable an API key?**

I'm wrapping the key-disabling call in a small internal tool and trying to work out which headers my wrapper has to expose. Where does `anthropic-version` stand?

On the Claude API's beta Disable API Key endpoint, `POST /v1/organizations/api_keys/{api_key_id}/disable`, the `anthropic-version` header is accepted as an optional string. Your wrapper can treat it as an optional setting for this call. If you do send it, it looks like this in a curl command:

```bash
-H 'anthropic-version: 2026-10-21'
```

The header is separate from the `api_key_id` path parameter, which holds the ID of the key being turned off.